**Finding MCP App code for your framework, or for none**

Developers who want to give an MCP server interactive UI in Claude conversations, and who work in React, Vue, Svelte or vanilla JS, can read example MCP App implementations in the `examples` folder of the modelcontextprotocol/ext-apps repository, which covers further options too. Anyone who prefers to skip a build step can write plain JavaScript and attach a single-tool app to the quickstart MCP server from the Claude docs, following "Add an interactive UI to your MCP server".